Some Claude Code plugins arrive without any marketplace, and Claude Code gives each route its own name. Plugins synced from a claude.ai account go under `synced`, those auto-loaded from `.claude/skills/` under `skills-dir`, those loaded through the `--plugin-dir` flag under `inline`, and built-in ones under `builtin`. All four are off limits as marketplace names, along with `claude-plugin-test`.